**Which part of a refusal carries the signal**

A JSON error body such as `{"error":"invalid_token","error_description":"Authentication required for this tool"}` is only advisory when a connector's MCP server refuses one of Claude's tool calls. What tells Claude to begin sign-in sits in the status line and one header:

```http
HTTP/1.1 401 Unauthorized
WWW-Authenticate: Bearer error="invalid_token", error_description="Authentication required for this tool", resource_metadata="https://example.com/.well-known/oauth-protected-resource/mcp", scope="orders:read"
```

Together these form the refusal used in lazy authentication, the pattern in which OAuth waits until a tool that needs the user's account is called.